Ten fields describe each limit that an organization gets from the beta List Spend Limits endpoint of the Claude API, `GET /v1/organizations/spend_limits`. The time of creation is in `created_at` and the time of the latest modification is in `updated_at`, both written as RFC 3339 datetimes. The limit's settings are in `amount`, `currency`, `period`, `scope`, `is_enabled` and `auto_raise`. An identifier beginning with `spl_` is in `id`. The remaining field, `type`, never varies and names the object: `spend_limit`.